Your own JSON-decodable Go type can hold the answer from an endpoint that the Anthropic Go SDK has no typed method for. Anything that `encoding/json` can deserialize is accepted. The other permitted destinations are one of the SDK's own models, a `[]byte`, and an `*http.Response`. Declare a variable of the chosen type, then hand over its address as the final argument of `client.Post`, written `&result` here.

```go
var params map[string]any
var result map[string]any

err := client.Post(context.Background(), "/unspecified", params, &result)
if err != nil {
	panic(err.Error())
}
fmt.Printf("%+v\n", result)
```